**Q: I can't find a separate replica setting for the tunnel client in the Claude Enterprise MCP tunnel Helm values. How do I control how many clients run?**

Use `gateway.replicaCount`. The chart applies the word `gateway` to the proxy and also to the pods, and each pod holds one tunnel client next to the proxy. The number of pods is therefore the number of tunnel clients. The default is 2.

The value matters most when you add another install of a tunnel that already exists, because all installs combined must stay at three tunnel clients or fewer. If the first install runs the default two pods, the new one has room for one:

```yaml
gateway:
  replicaCount: 1
```